**Finding Claude Code and Claude in Chrome usage in Team reports**

An admin who tracks Claude Code or Claude in Chrome usage on a Claude Team plan can keep looking at those products' own lines after members get the new unified Claude experience. That experience brings chat and Cowork together, and only chat and Cowork usage changes where it is filed. Any product other than these two stays under its own name in reports and is not rolled into Chat and Cowork unified.